Three situations call for client-side fallback, the beta Claude SDK middleware that passes a refused request to the next model in a developer's list. The first is calling Claude through the SDK when the API cannot perform the retry for the model or platform in use. The second is wanting a single setting that applies to all requests a client sends. The third is wanting to pick the fallback models yourself and hold each conversation on whichever model answered.